Some mornings Tomás, a game developer, finds newly added gateway models in Claude Code's `/model` list, and other mornings they are missing with no error at all. His studio's gateway takes four or five seconds to list its models when it is busy.

The cause is the time limit on gateway model discovery, the startup lookup that `CLAUDE_CODE_ENABLE_GATEWAY_MODEL_DISCOVERY=1` turns on for Anthropic Messages gateways. Claude Code sends this request:

```
GET /v1/models?limit=1000
```

By default it waits 3 seconds. A gateway that answers later than the timeout makes discovery fail silently, which explains why Tomás sees no message.

To allow a slow gateway more time, he sets `CLAUDE_CODE_GATEWAY_MODEL_DISCOVERY_TIMEOUT_MS`. That variable needs Claude Code v2.1.269 or later, so he should check his version before relying on it.